**Combining controls around an agent in a high-security environment**

A team deploying Claude Code or an Agent SDK application in a high-security environment doesn't have to pick one control. It can isolate the agent in a container, restrict its network, control its filesystem access, and validate its requests at a proxy, stacking these for more protection than any one gives. Which of them to combine is decided by the team's threat model and by what its operations require. Layering multiple controls in this way is known as defense in depth.